Tomás maintains the software for a community library and needs a build step that puts the client library into his in-chat book-reservation form, so that one HTML string carries everything.

Anthropic's `build-mcp-app` skill (in the `mcp-server-dev` plugin) shows the pattern for such an MCP-app widget. The server locates the ext-apps bundle with a `require` made by `createRequire(import.meta.url)`, reads it, rewrites its closing `export{…}` into `globalThis.ExtApps={…}`, and substitutes it for a placeholder comment:

```ts
import { readFileSync } from "node:fs";
import { createRequire } from "node:module";
const require = createRequire(import.meta.url);

const bundle = readFileSync(
  require.resolve("@modelcontextprotocol/ext-apps/app-with-deps"),
  "utf8",
).replace(/export\{([^}]+)\};?\s*$/, (_, body) =>
  "globalThis.ExtApps={" +
  body.split(",").map((pair) => {
    const [local, exported] = pair.split(" as ").map((s) => s.trim());
    return `${exported ?? local}:${local}`;
  }).join(",") + "};",
);

const widgetHtml = readFileSync("./widgets/widget.html", "utf8")
  .replace("/*__EXT_APPS_BUNDLE__*/", () => bundle);
```

In the widget, `App` comes from the global and is created inside an async IIFE (an immediately invoked function), since top-level `await` throws in older iframe contexts:

```html
<script type="module">
/*__EXT_APPS_BUNDLE__*/
const { App } = globalThis.ExtApps;
(async () => {
  const app = new App({ name: "…", version: "…" }, {});
  // …
})();
</script>
```